"If I add the summer intern as a developer, what can he do with our production keys?" asks the lead of a game-server hosting team.

For Claude Managed Agents, the answer follows from how vaults, the stores for agent credentials, are scoped. A vault belongs to the API workspace. Anyone with developer+ role in that workspace can create vaults, read them and attach them to sessions. Reading covers metadata only, because secrets are write-only.

The intern could therefore see that a credential exists but could never retrieve its secret value. He could also create a session with the production vault in `vault_ids`, and the agent in that session can do anything the stored keys allow. The lead should weigh that before granting the role in this workspace, and keep each stored key limited to the permissions its task needs.